An agent loop that aborts on any name mismatch will sometimes end Claude Sonnet 5.5 runs over small slips. The model now and then changes the letter case of a declared tool, sending `bash` where `Bash` was defined, or labels a known parameter with a near variant of its name. The advice for the code that dispatches these calls is to keep going and not fail outright. This practice is called tolerant tool-call handling.